**We'd like Claude to answer staff questions about our own annual report, and general knowledge obviously won't cover that. What approach should we look at?**

Retrieval-augmented generation (RAG) fits this need. It lets Claude answer questions based on your specific documents rather than just its general training knowledge.

You prepare the report ahead of time by splitting it into chunks, turning each chunk into an embedding (a numerical representation of the text) and storing those in a vector database. When someone asks a question, the system finds the most relevant chunk and sends it to Claude along with the question. Claude Academy's course on Claude with Google Cloud's Vertex AI shows this with a company document, where a question about software engineering retrieves the software engineering section as Claude's context.